**How do I stop the SDK from automatically resending my plugin uploads? Same question for the `ant` CLI.**

Set the retry option to `0` on the client that performs Plugins API uploads. Each call then sends exactly one request, where the default can send up to three. The option is `max_retries`, with these spellings in specific SDK languages:

| SDK language | Option |
| --- | --- |
| TypeScript, PHP | `maxRetries` |
| Java | `.maxRetries()` |
| C# | `MaxRetries` |
| Go | `option.WithMaxRetries()` |

The `ant` CLI offers no option that turns retries off. With the CLI, keep in mind that an earlier attempt might have stored the upload. Repeats matter here because no endpoint accepts an `Idempotency-Key` and a single version cannot be deleted.